**Is there a Claude Managed Agents setting that redacts or expires the conversation text in my self-hosted worker's log files?**

That work falls to you. In a self-hosted setup (beta), conversation content and tool outputs travel through your worker and remain in your environment. After delivery, Anthropic can't see what the worker does with session content, and the data sits outside Anthropic's data lifecycle controls. If your worker writes tool output to a log file, how long the file lives, what gets masked and when it is removed all depend on what you build. Implement retention, redaction and deletion to match your own policies.